"Did we block that one on purpose?" A help desk technician at a university department gets this question from a lecturer about one specific connector from the directory. She has the connector's ID and does not want to scroll through every block the organization has set.

Anthropic's beta organization API offers Get Connector Request Block for looking up a single entry. A Connector Request Block is an organization's block on one directory connector, and this endpoint retrieves the organization's block for the connector named in the path:

```
GET /v1/organizations/connector_request_blocks/{directory_connector_id}
```

She puts the connector's `directory_connector_id` in place of the placeholder. The lookup is scoped to that one directory connector. To see all of the organization's blocks instead, she would call `GET /v1/organizations/connector_request_blocks` without an ID, which lists them most recently set first.